# Questions and answers: two Claude Code errors that state their own fix

**I chose to stash during `/teleport` and saw "Nothing was stashed". What happened?**
Teleporting, whether through `/teleport` or `claude --teleport`, pulls a Claude Code cloud session into your terminal. The error begins `Error: Nothing was stashed: "f" is now a folder in place of a tracked file or link`, with the quoted name identifying the path. Git tracks a file or link there, but your checkout now has a folder.

**Did I lose anything?**
No stash was made, and neither the checkout nor the index changed. Claude Code refuses because stashing could delete the folder's files for good.

**How do I get the teleport through?**
Do what the end of the message says: either commit the change or move the folder elsewhere. Then teleport again.

**Claude Code says its configuration file is corrupted and prints several paths. Which one matters?**
When Claude Code can't parse `~/.claude.json` and finds a backup, the output includes lines like these:

```text
The corrupted file has been backed up to: /home/user/.claude/backups/.claude.json.corrupted.1793664000000
A backup file exists at: /home/user/.claude/backups/.claude.json.backup.1793660400000
You can manually restore it by running: cp -f "/home/user/.claude/backups/.claude.json.backup.1793660400000" "/home/user/.claude.json"
```

The `.corrupted.<timestamp>` path is the saved copy of the unreadable file. The `.backup.<timestamp>` path is the backup that was found, and the `cp -f` command copies it back over `~/.claude.json`.

**Where do I run that command?**
Run the line from your own output in your terminal. On Windows, use PowerShell. If the error returns afterward and the file still holds your configuration, fix its JSON.